**Claude Desktop on the Google managed service**

Claude Desktop can use Claude models through the same Google Cloud project that Claude Code uses on Claude Models on Google Cloud (Google managed). Claude Cowork sessions run in that app. An IT administrator usually deploys it to every device, so ask whether yours already has. To try it on a single device, fill in the same values by hand: the project ID and a region.